# Briefing for senior counsel: what `/review-contract` escalates

**Subject.** The `/review-contract` skill, in the Legal plugin of Anthropic's knowledge-work-plugins repository, has Claude review contracts against an organization's negotiation playbook. It does not provide legal advice, and its analysis should be reviewed by qualified legal professionals before being relied upon.

**Clauses flagged RED (Escalate).** The skill gives six examples:

- uncapped liability or no limitation of liability clause
- unilateral broad indemnification with no cap
- IP assignment of pre-existing IP
- no DPA (Data Processing Agreement/Addendum) offered when personal data is processed
- unreasonable non-compete or exclusivity provisions
- governing law in a problematic jurisdiction with mandatory arbitration

**What accompanies each RED flag.** Claude is told to state the specific risk behind the flag, show what the standard market position looks like, and supply market-standard alternative language. It also estimates business impact and potential exposure and recommends an escalation path.

**The summary.** Step 7, the Business Impact Summary, gives an overall risk assessment of the contract, the top 3 issues, a negotiation strategy covering what to lead with and what to concede, and any timeline considerations.

**Deal breakers.** Redlines are sorted into three priority tiers. Tier 1, Must-Haves (Deal Breakers), covers matters the organization cannot proceed without resolving: uncapped or materially insufficient liability protections, missing data protection requirements for regulated data, IP provisions that could jeopardize core assets, and terms in conflict with regulatory obligations.

**Concession rule.** Negotiations open with Tier 1 items, and concessions on Tier 3 (Nice-to-Haves) are traded for wins on Tier 2 (Should-Haves). Conceding a Tier 1 item is never allowed without escalation.